**When a review request in Claude Code gets an inline reply**

An ordinary message telling Claude Code to review its recent changes, report problems, and hold off on fixes can be enough for Claude to launch a review that runs free of the session's history. That outcome isn't guaranteed. Claude may respond directly in the conversation without launching anything. In that case, start the clean-context review by entering the command on your own:

```
/code-review
```